**Q: When I list federation rules with the Claude API, will I see anything about workspaces, or who created or changed a rule and when?**

Both appear in the example response for `GET /v1/organizations/federation_rules`. For workspaces, a rule includes `applies_to_all_workspaces` (shown as `true`), `workspace_id` (a string) and `workspace_ids` (an array of strings).

The audit fields come in timestamp and actor pairs: `created_at` with `created_by_actor_id`, `updated_at` with `updated_by_actor_id`, and `archived_at` with `archived_by_actor_id`. A timestamp looks like `2024-10-30T23:58:27.427722Z`. If it's archived rules you want to inspect, pass `include_archived=true`, because the List Federation Rules endpoint excludes them otherwise.